**`PATCH /blocks/{id}` and `DELETE /blocks/{id}`**

`PATCH /blocks/{id}` updates the content of a Notion block, but it cannot change the block's `type`. The body is keyed by the block's type, as the notion-api skill in anthropics/claude-tag-plugins shows:

```
{<type>: {...}, archived?}
```

`DELETE /blocks/{id}` archives the block, which is a soft delete. An archived block is restored with `PATCH {"archived": false}`.